**Q: One of our tokens has a fiat value in TRES Finance that looks off. How can I see what price was used and whether somebody changed it by hand?**

Pull Asset Fiat Values, whose API type for programmatic generation is `DAILY_ASSET_PRICING`. The `tres-report-advisor` skill in the TRES Finance plugin for Claude Code recommends it whenever pricing looks wrong. The report gives hourly asset prices for a day, so check the hourly prices for that asset on the relevant date. Then look at Price Source: a value of "manual" means someone overrode the price. Each export covers a single 24-hour period, so checking several days takes several exports.